**List Code Artifacts (Claude Compliance API)**

List Code Artifacts is the Claude Compliance API endpoint that lists Artifacts owned by organizations under the parent organization.

```
GET /v1/compliance/apps/code/artifacts
```

The same `/v1/compliance/apps/code/artifacts` prefix is shared by three endpoints that take an `artifact_id`: one downloads a specific version's content, one downloads an Artifact's current content, and one permanently deletes a Code Artifact with all its versions.